Claude Enterprise, Anthropic's offering for giving employees access to Chat, Claude Cowork, Claude Code, and company connectors, has a HIPAA-ready configuration. It is available with a BAA (business associate agreement) from Anthropic. Once the configuration is enabled, the organization can process Protected Health Information (PHI) through Claude in accordance with HIPAA.